A board-game publisher's rules-answering bot has a spreadsheet of who should do what: a tester only looks at things, a backend service does the daily work, and one lead manages the account. The developer expects to stack several permissions for each.

Claude Models on Google Cloud (Anthropic managed) has three predefined IAM roles, each granted on the Google Cloud project and each containing the one before:

- `roles/claude.viewer` (Claude Viewer) is read-only, with every `get` and `list` permission on workspace resources. It fits the tester.
- `roles/claude.user` (Claude User) adds creating and changing workspace resources, including sending messages. It fits the service.
- `roles/claude.admin` (Claude Admin) adds the permissions checked on the Anthropic organization. It fits the lead.

One role each is sufficient. The tester's role doesn't open the Claude Console, because of the three only `roles/claude.admin` does.